**Q: With message threads on the Claude API, I assume the very first call is also trimmed down, and I just pass a thread name from then on. Right?**

Not quite. The first request is the full one: it carries the entire conversation, and sending it starts the thread. Savings begin with the second request. From that point, each call contains two things, namely the messages that are new since the last turn and the ID of the previous response. So the link between turns is the previous response's ID, not a name you make up. Message threads were announced in public beta on November 2, 2026.